Timestamps agree, so a bakery chain's script declares success and stops looking. In the Compliance API's daily Security posture check, agreement between `attested_at` and the `created_at` of the newest stored `attested`, `changed`, or `renewed` activity is only the start. The `state` decides next, and a `null` `state` is treated as `in_force`.

- `in_force`, with a response `status` that pairs with the activity's value (such as `attested_completed` with `completed`): Match, nothing to do.
- `in_force`, with a `status` that does not pair: Look into. Once the next run that reads the organization shows it again, contact Anthropic support, once.
- `review_due`, `check_passing`, or `setting_changed`: Expected. The attestation (the sign-off) is not in effect. Act once on each new state without waiting for an activity; a return to `in_force` resets this.